**Briefing: routes around the proof in openshell-policy**

*Subject.* The openshell-policy reference in anthropics/claude-quickstarts checks NVIDIA OpenShell sandbox policies for Claude Managed Agents sessions against a signed ceiling, the most network access a kind of agent may have. Its architecture document lists ways that access can change or flow without passing through that check.

*Writes at the gateway.* Running `openshell rule approve` or `openshell policy update` at the OpenShell gateway changes a policy immediately, and no proof runs first. An approved proposal leaves a trace, because `grow`, the component that decides proposals, records it as a grant with `approved_by: gateway`. A `policy update` involves no proposal, so nothing records it. The backstop is `verify-sandbox`, which examines the entire policy, whatever its origin, when the session's next work item comes in.

*Gateway settings.* The reviewer would be bypassed by a gateway-wide policy or by `proposal_approval_mode=auto`. The script `stack/openshell-settings.sh` sets these, and the reference does not check them again later.

*Traffic outside the sandbox.* Managed Agents dials MCP servers itself, and web search and web fetch run on Anthropic's side, so the ceiling governs neither. A self-hosted environment has no allowlist for MCP servers. The `admit` step turns away a session that has any of them unless its profile sets `outside_routes`. It looks only when a work item arrives, which means a session updated afterwards is caught at the next one.

*Next step.* The document names gateway interceptors, which are in OpenShell 0.1.2 but were not tried in the reference, as the next thing to prototype. A ceiling check at the gateway would bind every write to a sandbox's policy, a person's `rule approve` and `policy update` included, and close what the document calls the largest gap in the design.